**Filtering out failed attempts silently**

*My script for a Claude API eval hillclimb drops errored and truncated attempts before averaging, and the results page beyond `report.html` never mentions them. Clean means, so I'm done?*

Half done. Leaving those attempts out of the means is correct: neither an attempt that errored nor one whose output was truncated goes into an average. They still have to be reported, though. Count them and show the counts beside the means they were excluded from. For example, a variant (one version of the app being scored) with two errored attempts and one truncated attempt gets its mean followed by "2 errored, 1 truncated".